When a tool in an @Claude session needs a secret, such as an MCP server's API key or an OAuth token that a connection created, the secret can be injected by a reusable policy bundle called an identity profile. Such a secret does not show up in chat, and its scope is the session. The `config-guide` skill of `claude-tag-troubleshoot` (GitHub repository `anthropics/claude-tag-plugins`) calls this part of a profile its credentials.